# Code review: a Python helper that ignores `stop_reason`

The submitted helper calls the Claude Messages API through the Anthropic Python SDK:

```python
def ask(client, messages):
    while True:
        response = client.messages.create(
            model="claude-opus-5-6", max_tokens=1024, messages=messages
        )
        if response.content:
            return response
```

**Comment 1.** The helper treats any successful, non-empty response as finished. Errors report only that processing a request failed. The reason why generation ended is in `stop_reason`, which every successful response includes, and it should determine whether the caller uses the output, continues, retries, or switches to a fallback model.

**Comment 2.** A response with `stop_reason` equal to `max_tokens` hit the 1024 limit and was cut off, yet it would be returned as complete. It needs a higher `max_tokens` or a continuation.

**Comment 3.** The loop repeats an identical request when content is empty. Claude occasionally returns an empty `end_turn` response of exactly 2–3 tokens, typically because it has determined that the turn is complete. The usual causes are text blocks placed right after tool results and a completed response sent back with nothing added. An unmodified retry won't change that determination. Fix the message structure first, and keep a new "Please continue" user message as the final option, never while an async tool call is still running.

**Suggested revision**, for requests without async tools or Resumable Messages (beta):

```python
def ask(client, messages):
    response = client.messages.create(
        model="claude-opus-5-6", max_tokens=1024, messages=messages
    )
    if response.stop_reason == "end_turn" and not response.content:
        messages.append({"role": "user", "content": "Please continue"})
        response = client.messages.create(
            model="claude-opus-5-6", max_tokens=1024, messages=messages
        )
    if response.stop_reason == "end_turn":
        for block in response.content:
            if block.type == "text":
                print(block.text)
    elif response.stop_reason == "max_tokens":
        print("Response was cut off at token limit")
    return response
```

Text is printed only for `end_turn`, the most common value, which marks a natural completion.